Sync from GitHub can be run again on a Claude design system after the first import from a code repository. On a later sync, changed values update and new ones are added, while usage notes, overview text, fonts and assets stay. When the code no longer defines a token, Claude lists that token and asks before removing it. Design systems are in beta on Pro, Max, Ultra, Team and Enterprise plans and not available on the Free plan.